An advisor who says "I have a new prospect", "I met with a potential client/customer", "[name] is interested in becoming a client" or "how should I proceed with [name]" may not have any files yet, but those remarks are listed triggers for an intake workflow. So are explicit requests such as "new prospect intake", "prospect intake", "/prospect-intake", "process [prospect]'s files", "clean up [prospect]'s statements" and "what to expect note for [prospect]". All of them start the prospect-intake skill in Claude for Financial Advisors, a plugin from Anthropic.